**Q: Our sessions fell off last week and I also suspect some pages are slow. Which commands in the Windsor.ai for Web Analytics plugin should I run in Claude?**

Two slash commands match those problems. For the fall in sessions, run:

```
/find-traffic-drop
```

It finds the channel, source or landing page behind a drop in sessions or organic clicks. For the speed question, run:

```
/page-speed-check
```

That command returns Core Web Vitals and the performance score for the site's top landing pages, taken from PageSpeed Insights. Both commands ship with the Windsor.ai for Web Analytics plugin listed in the Claude marketplace.